**Verifying a signed challenge for a subscription the receiver has never seen (MCP Events)**

A webhook receiver always verifies a signature before acting, even when the subscription `id` on the request is unknown to it. That situation arises under SEP-3415, the MCP Events extension created 2026-10-05, because the verification challenge for a first subscribe goes out before the `events/subscribe` call has returned. Lookup by `id` is impossible, so the candidates are the registered secrets still lacking an `id`. If none matches, the nonce is not echoed. If one matches, the receiver echoes it and is allowed to bind that secret, without awaiting the subscribe response, to the `id` in the `X-MCP-Subscription-Id` header.